# Worked Example: Moving Claude Sign-In Codes to a New Phone Number

Priya has a Claude Pro account with two-step verification by text message, so each email sign-in ends with a six-digit code sent to her phone. She is getting a new number, and her old one still receives texts for another week.

## What she does

Priya makes the change now, because the number should be updated while the current one can still get texts. She opens claude.ai in a web browser, goes to Settings > Account, and clicks "Change" beside Text message codes in the Two-step verification section.

Claude shows "For your security, sign in again to change this setting." Setting up, changing, or turning off two-step verification is allowed only shortly after a sign-in. Logging back in will require a texted code, so she first makes sure her old number is receiving messages. It is, so she logs out, signs in, enters the code, and heads straight to Settings > Account.

She clicks "Change," enters the new number, and clicks "Text me a code." The six-digit code arrives at the new number, and she enters it and clicks "Confirm." Future codes go to the new number.

## If she had waited

Suppose the old number had already stopped receiving texts. Logging out or clicking "Sign in again" would leave her at the "Confirm it's you" screen with no code and no way past it. Support couldn't turn the feature off or sign her in. She would need to stay logged in wherever she already was, since those browsers and apps should keep working for now.

A lost phone or SIM card is a different case. When the number still belongs to the user, the mobile carrier can usually move it to a new SIM card.